`distinct_session_count` and `message_count` are activity fields in the Claude API's beta Get Project Usage response (`GET /v1/organizations/analytics/projects`, Claude Enterprise, `read:analytics` scope). The first counts sessions, meaning the project chat or a thread, that made at least one request to Claude; a failed or cancelled request counts only if its list price is above zero, and the field is null on aggregated rows where a distinct count cannot be computed. The second is the number of messages users sent in the project on the requested day.